`ANTHROPIC_LIVE=1` is the setting that enables live tests against real cloud providers in anthropic-sdk-ruby, and without it those tests don't run. The Bedrock/AWS unit tests have a different dependency: they read ambient AWS state, meaning `AWS_*` variables and `~/.aws` profiles. If they fail locally on region, profile or credential lookup, the repository's CLAUDE.md says to run them with `AWS_*` unset and with these settings:

```sh
AWS_CONFIG_FILE=/dev/null AWS_SHARED_CREDENTIALS_FILE=/dev/null
```